**Comparing two revisions of a skill**

Coaches at an online chess school complain that game annotations read differently this month. The developer suspects an edit to the annotation skill and builds a small tool that fetches two revisions and shows them side by side.

On Claude Platform on AWS, the IAM action `aws-external-anthropic:GetSkill` supplies the reads for that comparison. It authorizes four routes:

```text
GET /v1/skills/{id}
GET /v1/skills/{id}/versions
GET /v1/skills/{id}/versions/{version}
GET /v1/skills/{id}/versions/{version}/content
```

The tool lists versions with the second route, then downloads each chosen version's bytes with the fourth. A dropdown of all skills calls `GET /v1/skills`, which belongs to a different action, `ListSkills`, so the policy allows both. Since metadata and content share `GetSkill`, any principal holding read-only access can download skill bytes as well as see which skills exist.